# Client and Stream Compared in the Zoom Video SDK for Web

Two objects divide the work in the five-step pattern that the Zoom plugin's video-sdk skill, in Anthropic's knowledge-work-plugins repository, says every feature follows. The steps are to create the client, initialize it, join a session, get the stream, and then use features while listening for events.

| | Client | Stream |
|---|---|---|
| Obtained from | `ZoomVideo.createClient()` | `client.getMediaStream()` |
| When | Step 1 | Step 4, only after joining |
| Typical calls | `init()`, `join()`, `on()`, `leave()` | `startVideo()`, `startAudio()`, `attachVideo()`, `detachVideo()` |

Setup belongs to the client. Its `init(language, dependentAssets, options)` call selects the asset source: `'Global'`, the default, points to `https://source.zoom.us/videosdk/{version}/lib/`; `'CDN'` to `https://dmogdx0jrul3u.cloudfront.net/videosdk/{version}/lib/`; and `'CN'` to `https://jssdk.zoomus.cn/videosdk/{version}/lib`. A full custom path to self-hosted assets is also accepted.

Events are registered on the client too, through `client.on('event', handler)`, although a handler may act on the stream. In the skill's complete example, alongside `peer-video-state-change`, the `user-added` handler is where a UI container is created for a new participant, and `connection-change` reads `payload.state`. The `user-removed` handler receives an array payload and uses both objects:

```javascript
client.on('user-removed', (payload) => {
  console.log('User left:', payload);
  // Clean up UI for user
  stream.detachVideo(payload[0].userId);
});
```

The example's sequence moves between the two. After `client.join()` completes, it gets the stream, sets up listeners on the client, starts the user's own video and audio on the stream, renders that video, and finally renders existing participants. Exiting returns to the client with `await client.leave()`.